**Q: My cost per lead shot up this week. If I run my ads through Claude's small business plugin, will it tell me to pause the campaign?**

It is written to avoid that. The ad-manager skill in Anthropic's Small Business plugin, kept in the GitHub repository anthropics/knowledge-work-plugins, treats pausing a campaign over a one-week jump in cost per lead (ad spend divided by leads received) as a mistake. Its gotchas file, a list of failure modes that waste an owner's ad budget, shows this illustrative response as the bad example:

```
Cost per lead jumped from USD 54 to USD 89 this week. Pause the campaign.
```

The file's reasoning is that small accounts swing hard from week to week, so a single week is too little evidence to justify shutting a campaign off.